A developer building a note-keeping assistant for a property-management firm writes a quick handler: take whatever path Claude names, open it on the server, return the contents. A reviewer points out that the server also holds configuration files, and nothing in the code keeps requests away from them.

The memory tool on Claude Platform, available on all Claude 4 and later models, is client-side. Claude requests file operations and the application executes them, so limiting their reach falls to the application. For security, every memory operation should be restricted to the `/memories` directory. This safeguard is called path traversal protection.

The handler must reject any path that falls outside `/memories`. A `view` of `/memories/tenants.txt` can go through to the mapped storage, while a path leading to the server's configuration is refused. The restriction covers all operations, including those that create, update or delete files.